Start with a 5,000-token system prompt, add 10,000 filler tokens on every user turn, and run 45 requests: that was the shape of each Claude Haiku 5.5 session in a Messages API test that Anthropic ran on October 21, 2026. In one setting, 15 replies per session were generated from prompts larger than 100,000 tokens, which puts them at the model's long context prices. That setting was compaction at a token threshold, which summarizes the conversation, with its trigger left at the default of 150,000 tokens.